**What kind of messages show up in `last_error` for a Claude API telemetry destination? I was hoping to see my collector's response body for debugging.**

You won't see it there. The `delivery_health.traces.last_error` field describes the most recent failed delivery to your OpenTelemetry destination, and it never contains the endpoint's response body, a header value, a network address or TLS details.

Example messages are `temporary DNS failure`, `TLS failure`, `timeout`, `connection failure`, `invalid address`, `HTTP error (status 503)` and `redirect (status 301)`.

One message covers two situations. The Claude API reports `invalid address` both for a hostname that doesn't exist and for an address that isn't publicly routable, so check both possibilities when it appears.